A video producer is trialing many new tools and her tracking sheet is always out of date. Oscar Estrada, Senior AI Creative Technologist at HubSpot, built a dashboard for his team that tracks all the AI video tools they are piloting. The dashboard is a Claude artifact backed by a JSON file, which holds an entry for each tool with the metadata that fills the dashboard. A Claude skill updates it periodically with new information from notes, meetings, and other web sources, and the dashboard also connects users to trainings and workflows. Estrada said that Claude Cowork's file system access and sub-agents have been key to keeping the JSON file up to date.